Catching a failed signature check in Python means naming the exception class, and that class lives outside the `anthropic` namespace. A handler that starts self-hosted Claude Managed Agents workers (beta) from webhooks therefore carries a second import:

```python
import standardwebhooks

try:
    event = client.beta.webhooks.unwrap(raw.decode(), headers=headers)
except standardwebhooks.WebhookVerificationError:
    ...
```

To get `standardwebhooks` onto the handler host, install the SDK with its webhooks extra, written `anthropic[webhooks]`.